**The "Staff the desk" button**

"Staff the desk" is a button on the Setup tab of the research-desk workshop app in Anthropic's cwc-workshops repository, which is built on Claude Managed Agents. Clicking it creates a Skill, three more Agents and a memory store. The agents are two specialists (a financials extractor and a risk analyst) and a filing analyst that coordinates them. The memory store, named `desk-memory`, holds the desk's long-term knowledge and is mounted into every session as a filesystem. All of these resources are persistent and versioned, and the local file `desk.json` records only their ids.